**Our traces contain `anthropic.messages.create` spans that nobody remembers asking for. What's the off switch?**

Nobody had to ask, because the Anthropic SDK's OpenTelemetry spans are on by default and go to the tracer provider, the span-creating object, that your application registered. To disable them from the environment, set `ANTHROPIC_OPEN_TELEMETRY=false`. In code, you turn them off for a single client:

```python
from anthropic import Anthropic

quiet_client = Anthropic(open_telemetry=False)
```

Go uses `option.WithoutOpenTelemetry()` and Rust uses `.open_telemetry(false)`. The per-client switch suits a case such as a different library that already traces the SDK. If you rely on the variable, check how your clients are built: one that is given `open_telemetry` settings in code overrides the `ANTHROPIC_OPEN_TELEMETRY*` variables, and omitted settings take their defaults.